**Is gcloud mandatory for switching on the services that Claude Models on Google Cloud (Anthropic managed) needs? I don't have it installed.**

It's optional. You have two routes in the Google Cloud console, the Claude page and **APIs & Services**, and both let you enable `claude.googleapis.com` and `anthropic-managed-claude.cloudpartnerservices.goog`.

The command line is the third route, should you install gcloud later. Put your own project ID where `my-project-id` appears:

```bash
gcloud services enable claude.googleapis.com \
  anthropic-managed-claude.cloudpartnerservices.goog \
  --project=my-project-id
```

One known snag with that command: gcloud may fail to find `anthropic-managed-claude.cloudpartnerservices.goog`. In that case, rerun it as the account that completed the Marketplace purchase, or contact your Anthropic account representative.